A game studio's tools programmer, Oskar, uses the Claude API to draft quest dialogue. He tries to carry on from a paused response using the value it gave him, but the API reports that it could not continue from there. He wants to get the writers moving again.

The error is `resumption_token_unusable`, returned by the Claude API beta Messages endpoint with HTTP status 400. It means the request could not continue from `resumption.token`, the token from the paused response.

Oskar's way forward is a new turn, and the steps depend on his setup. Ordinarily he removes two things from the request: the token and the blocks he had appended. If he is working on a Thread, he creates a new Thread instead.